**Deciding whether an Agent Skill is worth its cost**

A skill that takes 13 seconds longer but lifts the eval pass rate by 50 percentage points probably earns its place, while one that uses twice the tokens to gain 2 points might not. Making that call for an Agent Skill means weighing extra time and tokens against the higher pass rate, measured between runs with and without the skill. Those differences appear as `pass_rate`, `time_seconds` and `tokens` in the `delta` object of `benchmark.json`.